On-demand compaction asks Claude for a summary that can replace earlier messages in a conversation, and background compaction (beta on Claude Platform, often called async compaction) moves that request off the conversation's path. The regular compaction loop pauses until the compaction response returns. The background variant does not pause: while Claude writes the summary, the application goes on sending turns with the complete, unsummarized history. The summary block is swapped in later, after it arrives. Requests use the beta header `compact-2026-09-04` with a supported model such as Claude Opus 5.6.